**Q: Couldn't a company like Yoodli ship a so-so AI roleplay tool first and win the sales team over later as it improves?**

Yoodli CTO Derek Sessions argues that this is unlikely to work. In Anthropic's case study on Yoodli, which builds AI sales roleplays on Claude, he described a high bar for any AI-powered alternative to traditional training: "These tools often get one real chance to make a first impression with a team." He went on to explain the consequence of missing that chance: "If the experience feels artificial or unhelpful, users quickly lose trust and are unlikely to come back." In his view, then, an AI practice tool often has to feel realistic and useful the first time a team tries it.